Organization usage figures on a Claude plugin's page, such as **Adoption** (people who used it) and **Activity** (runs), are a Team and Enterprise feature that behaves differently for two kinds of plugin. For a plugin you made, the page shows the figures for its published copy when that copy is live in your organization. For a plugin someone shared with you, the page doesn't show the organization figures.